Capacity estimation in the roadmap-update skill of Anthropic's Product Management plugin begins with the number of engineers and the time period. Known overhead is then subtracted: meetings, on-call rotations, interviews, holidays and PTO (paid time off). Ramp time for new team members is also factored in. The skill cites what it calls a common rule of thumb, that engineers spend 60-70% of their time on planned feature work.